# Worked example: reading a Pause Deployment response

An engineer calls `POST /v1/deployments/{deployment_id}/pause` on the Claude API to pause a Claude Managed Agents (beta) deployment, then wants to record what the deployment does and when it last ran. The 200 response supplies both answers, because the endpoint returns the deployment itself as a `BetaManagedAgentsDeployment` object. This excerpt comes from a sample response:

```json
{
  "id": "depl_011CZkZcDH3vPqd7xnEfwTai",
  "type": "deployment",
  "name": "Daily order report",
  "initial_events": [
    {
      "content": [
        {"text": "Compile yesterday's orders into report.md.", "type": "text"}
      ],
      "type": "user.message"
    }
  ],
  "schedule": {
    "expression": "0 9 * * 1-5",
    "timezone": "America/Los_Angeles",
    "type": "cron",
    "last_run_at": "2026-03-16T16:00:09Z",
    "upcoming_runs_at": ["2026-03-17T16:00:00Z", "2026-03-18T16:00:00Z"]
  }
}
```

**What does it do?** The `initial_events` array has a single `user.message` event. Its text block asks the agent to compile yesterday's orders into `report.md`.

**When does it run?** The schedule has type `cron`. Read in the `America/Los_Angeles` timezone, `0 9 * * 1-5` fires each weekday morning at 9:00. The returned schedule adds `last_run_at`, here 16:00:09 UTC on March 16, 2026, and lists timestamps in `upcoming_runs_at`.

**What else is available?** Beyond the `depl_` ID, `type`, `name`, `initial_events` and `schedule` shown above, the full sample object includes `description`, `agent`, `environment_id`, `vault_ids`, `resources`, `budget`, `async_tools`, `metadata`, `status`, `paused_reason`, `created_at`, `updated_at` and `archived_at`.